When setting up keyless sign-in for an aquarium's exhibit-caption writer, a developer registered the identity provider's keys directly with Anthropic. Months later the provider rotates its signing key, and every sign-in returns `401 authentication_error`.

Workload Identity Federation verifies the provider's JWT against a JSON Web Key Set (JWKS) before issuing an Anthropic token. The exchange returns this `401` when the JWKS fetch fails, when the JWKS is stale, or when the JWT was signed with a key that is not in the JWKS.

The remedy depends on the issuer's JWKS mode. The aquarium's issuer uses `inline` mode, so the developer must update the issuer with the rotated keys. For an issuer in `discovery` or `explicit_url` mode, the check is different: confirm that the JWKS endpoint is reachable on port 443.